The Linked Billing Beta Terms, published at anthropic.com/legal/linked-billing-terms, are what a developer accepts for their organization while creating a Linked billing OAuth app in the Claude Console. Linked billing is the beta feature in which customers pay for a product's Claude usage through their own Claude organizations. Claude Platform OAuth, the prerelease Beta Service these apps use, is provided under the developer's agreement with Anthropic, such as the Commercial Terms of Service, along with the Service Specific Terms.